**Q: First week working with Zoom's API here. It keeps answering "Validation Failed." and tells me a field is invalid, but not why. Where do I even start?**

Start with the fields named in the response's `errors` array, where each entry gives a `field` and a `message`. For these field validation errors, the common-errors reference in the partner-built Zoom plugin for Claude advises three checks:

1. Check each field's format in the API documentation.
2. Verify that the required fields are present.
3. Ensure the data types match, for example number vs string.

If the array names `start_time` and `type`, as in the reference's example, run those three checks against the values your request body sends for those two fields.